**`ant apply` in the setup step of a Claude Managed Agents integration**

`ant apply` syncs definition files to Claude Managed Agents. Agents and environments (the sandbox configs) are written as version-controlled files, the command creates or updates them, and their IDs land in `claude-lock.json`.

```sh
ant apply --dry-run -v agents/<name>.md environments/<name>.yaml
ant apply agents/<name>.md environments/<name>.yaml
```

The first line prints the plan and changes nothing; the second asks, then creates. Name the files explicitly, because `.` or a directory is walked and anything else resembling a resource gets created too. An `ant` older than 2.18.0 should be upgraded.